**Two prerequisites for per-user reports**

A consultant named Tomás is scoping a dashboard for a law firm that wants a daily list of employees and their Claude activity. Before quoting the work, he needs to know what the firm must have in place.

The endpoint for the job is List User Activity in the Claude API, `GET /v1/organizations/analytics/users`, which reports activity metrics for each user in an organization. It comes with two conditions. First, it is available to organizations on a Claude Enterprise plan, so Tomás should confirm the firm's plan before writing any code. Second, the API key making the request must carry the `read:analytics` scope, the permission that this endpoint requires. A key the firm already uses for other work qualifies only if it has that scope.